**`max_tokens` set to 1**

Giving `max_tokens` a value of 1 limits Claude's response to a single token:

```
"max_tokens": 1
```

This usage is recorded in an evaluation answer in the Claude Cookbook guide "Retrieval augmented generation" (July 2, 2024). The answer produced by the guide's pipeline and the reference answer agreed on both the name `max_tokens` and the value 1, so the judge model, Claude 3.5 Sonnet, marked the generated answer correct.